**Q: Which packages and functions do I use to register a widget tool in TypeScript?**

Anthropic's `build-mcp-app` skill imports `McpServer` from `@modelcontextprotocol/sdk/server/mcp.js`, and `registerAppTool`, `registerAppResource` and `RESOURCE_MIME_TYPE` from `@modelcontextprotocol/ext-apps/server`. `registerAppTool` registers the tool that returns data, taking the server, a name, a config object and a handler. `registerAppResource` registers the resource that serves the widget, and its callback returns `contents` holding `uri`, `mimeType` and the HTML as `text`. In this example, `pickerHtml` is your HTML string.

```typescript
import { McpServer } from "@modelcontextprotocol/sdk/server/mcp.js";
import { registerAppTool, registerAppResource, RESOURCE_MIME_TYPE }
  from "@modelcontextprotocol/ext-apps/server";
import { z } from "zod";

const server = new McpServer({ name: "contacts", version: "1.0.0" });

registerAppTool(server, "pick_contact", {
  description: "Open an interactive contact picker",
  annotations: { title: "Pick Contact", readOnlyHint: true },
  inputSchema: { filter: z.string().optional() },
  _meta: { ui: { resourceUri: "ui://widgets/contact-picker.html" } },
}, async ({ filter }) => {
  const contacts = await db.contacts.search(filter);
  return { content: [{ type: "text", text: JSON.stringify(contacts) }] };
});

registerAppResource(
  server,
  "Contact Picker",
  "ui://widgets/contact-picker.html",
  {},
  async () => ({
    contents: [{
      uri: "ui://widgets/contact-picker.html",
      mimeType: RESOURCE_MIME_TYPE,
      text: pickerHtml,
    }],
  }),
);
```